**Sequence of a cash-flow-snapshot run, from flags to follow-up**

This is the order of the closing stages of the cash-flow-snapshot skill in Anthropic's small-business plugin, which forecasts cash over 30, 60 and 90 days.

**Before the forecast.** Nothing waits for approval. The skill is read-only, so it has no approval gate ahead of generating the forecast.

**Flagging.** Claude is instructed to write one-line flags of four named kinds. Late-payer risk covers a customer whose usual lateness pushes an invoice out of a window. Payroll crunch covers a possible shortfall at payday. A thin data warning reports that too few payments are on record and the confidence band is set to the default ±30%. A no-connector warning reports a CSV-only run, lacking real-time accounts payable or recurring cost data, with wider bands than normal.

**Chat summary.** It gives a title with the date range, the sources used, and the opening balance with its as-of date, or "none on file — net change only". Then comes a table of 30-, 60- and 90-day net in Expected, Low and High columns, with currency codes instead of bare symbols, and a short bulleted list headed "⚠ Risks flagged: <count>".

**Reminder.** After delivery, the owner is told which sources the forecast rests on, that it is not a substitute for accounting advice, and to verify with their bookkeeper before making financing decisions.

**Next steps.** Claude offers the single most relevant action and at most two more: `/plan-payroll` when a payroll crunch was flagged, `invoice-chase` to bring collections forward, and `/close-month` to give the next forecast clean books. An offer declined this session is never repeated.